**`subscription_item_quotas`**

A `subscription_item_quotas` update records that the organization's subscription seat quotas were changed. The Compliance API returns it from `GET /v1/compliance/activities` as an entry in the `updates` array of a `claude_organization_settings_updated` activity. `current_value` is a map from seat type to quantity immediately after the change, and `previous_value` is the same kind of map immediately before it. Both maps are optional and may be null. Inside a map, a null quantity means that the item is unlimited or unmetered.